Getting the relevant coding rules before writing or refactoring code, and clearing pull request review feedback without leaving the agent session, are the two tasks that one Claude Code plugin handles through a link to an AI-powered code quality platform. That platform belongs to Qodo, and the plugin carries the Qodo name. Consistent enforcement of an organization's coding standards across its whole development lifecycle is, by the listing's own account, what the Qodo plugin provides.